In a draft for a genealogy site's family-story writer, the Python function that requests an identity token passes the audience as a plain string and returns the whole response object. Both details need correcting before it can serve the Claude API.

The function is a token provider for Workload Identity Federation with Idira Secure Workload Access (SWA). It fetches the JWT-SVID, a short-lived JWT carrying the workload's SPIFFE ID, using the third-party `spiffe` package:

```python
from spiffe import JwtSource  # pip install spiffe

AUDIENCE = "https://api.anthropic.com"

jwt_source = JwtSource()


def fetch_jwt_svid() -> str:
    svid = jwt_source.fetch_svid(audience={AUDIENCE})
    return svid.token
```

`JwtSource()` connects to the SWA Agent socket at `SPIFFE_ENDPOINT_SOCKET`. The `audience` argument takes a set of strings, hence the braces, and should contain only the Anthropic audience. The return value is the string `svid.token`. The Anthropic Python SDK calls this function whenever it needs a new access token.